**Project instructions** is a Claude Code setting (v2.1.277 or later) that controls which instruction files Claude reads. Type `/config` in a terminal session and pick one of four values:

- `claude-md-or-agents-md`, the default: `CLAUDE.md` files, or `AGENTS.md` files when no `CLAUDE.md` or `CLAUDE.local.md` is in the working directory or above it
- `claude-md-and-agents-md`: both kinds together
- `claude-md`: `CLAUDE.md` files only
- `managed-only`: only the organization's managed `CLAUDE.md` and auto memory (Claude's own notes) at launch

A new value applies from the next message you send and in every new session.